When a Zoom Chatbot API integration receives no webhook events at all, there are three places to look. Is the endpoint publicly reachable, and over HTTPS? Is the right app or account both installed and subscribed? Are the verification settings, namely the secret token and the validation flow, set correctly? This checklist comes from `webhook-issues.md`, the Team Chat webhook troubleshooting file of the partner-built Zoom plugin for Claude, kept in the anthropics/knowledge-work-plugins repository on GitHub.